A museum kiosk team wants Claude to read exhibit pages with only some browsing abilities switched on. They generate the on/off settings from an admin panel, and certain combinations make every request fail before Claude says anything.

The browser use tool (`browser_toolset_20260801`) on the Claude API takes per-member settings in `configs`, where a member is one of the toolset's tools, such as `navigate` or `screenshot`. The API returns an `invalid_request_error` in four `configs` situations. One is a key that isn't the name of a member. Another is a member's value holding any field besides `enabled` or `defer_loading`. A third is enabled members whose `defer_loading` values disagree with each other. The last is a configuration that leaves no member enabled.

The admin panel can prevent all four by offering only real member names, emitting only those two fields, applying one `defer_loading` value across enabled members, and requiring at least one member to stay on.